A beekeeping cooperative's developer saved a new storage setting in `compose.config.yaml` and wonders what makes the hive-records agent pick it up. On Docker Compose, a `files.store` setting for the Files API (in preview) in self-hosted Claude Managed Agents takes effect through two commands, run in this order:

```bash
docker compose stop sandbox
docker compose up -d --force-recreate cma-server sandbox
```

They are the middle of a longer sequence. Beforehand, the developer stops clients, confirms that no session is `running`, and waits 1 minute longer than `CMA_SANDBOX_MAX_IDLE` (2 minutes if it is unset). Afterward, the `cma-server` log must show that the file store works, and the `sandbox` log must show `sessions get their files under /mnt/session`. The full sequence applies to every later change of `files.store` as well as the first.